**I backgrounded a Claude Code conversation, it stopped right away, and now `claude attach` prints `This session has no saved transcript`. What happened?**

When a session was backgrounded from another conversation and stopped before running a turn of its own, opening it makes Claude Code resume that original conversation. If Claude Code can't find the conversation, it refuses. `claude attach` prints the message you saw, while agent view (`claude agents`, in research preview) shows a `restart this session fresh` hint below the session list. Pressing `Enter` on the same row again restarts the session with an empty conversation. You can also run this from the shell:

```bash
claude respawn <id>
```